**Quick one: what shape does a plain text prompt take for a Managed Agents session in Python? A bare string?**

It takes the shape of an event. Claude Managed Agents sessions receive input through `client.beta.sessions.events.send`, which takes the `session_id` and a list of `events`. A prompt is a `user.message` event whose `content` is a list of blocks, and the text goes inside a `text` block:

```python
client.beta.sessions.events.send(
    session_id=session.id,
    events=[
        {
            "type": "user.message",
            "content": [{"type": "text", "text": "Review the auth module"}],
        }
    ],
)
```

`session` is the object returned by `client.beta.sessions.create`. If you plan to read the agent's events, open the session's event stream before this call, because the stream delivers only events that occur after it opens.